A camping-gear rental chatbot's team has a receiver that only listens for Anthropic's notices about storage buckets. They assumed trouble with the company's encryption key couldn't affect it, yet it went silent as soon as the key became unusable.

The receiver is an organization webhook endpoint, a beta feature of the Claude API, and the team's default workspace uses a customer-managed encryption key. Once that key encrypts any single value of an endpoint (`name`, `description` or the signing secret), the endpoint depends on the key. Creating the endpoint while the key is in effect, sending any update or replacing the secret is enough.

While Anthropic can't use the key, deliveries to a dependent endpoint fail for every event type, storage events included. Anthropic drops those events and never sends them later. Deliveries resume once the key is usable again, and the team should then catch up by listing its buckets and checking `status.healthy`.